**Anthropic C# SDK version 13.0.0**

Version 13.0.0 of the Anthropic C# SDK was released on 2026-10-21. It added support for a new version of the Claude API, API version 2026-10-21, and the release notes listed that support under breaking changes as well as under features. The release moved the SDK's major version from 12 to 13. The last 12.x release before it was 12.60.0, dated 2026-10-20.